A food-delivery app sorts incoming complaints into a handful of buckets and wants no reasoning step for so simple a job. After the team moved the sorter to Claude Sonnet 5.5, the line that used to switch reasoning off began producing a 400 on every call.

Claude Sonnet 5.5 rejects `thinking: {type: "disabled"}` with a 400. The way to turn thinking off on this model is a different thinking type, `between_tools`:

```json
"thinking": {"type": "between_tools"}
```

This value has a condition: it must be sent at effort `high` or below. The default effort on Claude Sonnet 5.5 is `high`, which meets that limit. Dropping the `thinking` field isn't a substitute, since adaptive thinking is on by default on Claude Sonnet 5.5. The fix is also specific to this version, because Claude Sonnet 5.6 returns a 400 for `between_tools`.